The operations manager of a small research lab notices that her team's tool can open a particular message through Anthropic's beta Compliance API. She asks why that item is available to read at all.

The review API states this in `BetaComplianceReviewReadReason`, which says why a review item is readable. It has one listed variant, the object `BetaComplianceReviewSafeguardsReason`, identified by this field:

```
type: "safeguards_review"
```

The meaning of that variant is that Anthropic flagged the item for the organization to review. When the team's tool sees `"safeguards_review"`, it can tell the manager that the item is readable because Anthropic flagged it for her lab. No other read reason is listed, so `BetaComplianceReviewSafeguardsReason` is the one case the tool has to recognize.